A hobbyist maintaining a plain HTML site for his chess club loads Zoom's custom video library with a script tag and no build tools. He pastes in code written for npm projects, and the name `ZoomVideo` is not available.

The `build-zoom-video-sdk-app` skill in the Zoom plugin for Claude, in Anthropic's knowledge-work-plugins repository, covers this case. The CDN build of the Zoom Video SDK, used without a bundler, exports as `WebVideoSDK`, not `ZoomVideo`, and the code must use its `.default` property:

```javascript
const ZoomVideo = WebVideoSDK.default;
const client = ZoomVideo.createClient();

await client.init('en-US', 'Global', { patchJsMedia: true });
await client.join(topic, signature, userName, password);
```

The first line replaces the npm import. After it, the create, initialize and join calls are the same as in the bundler version.